**Token issuer selector (Claude Console, Microsoft Entra tile)**

The **Token issuer** selector is part of the Claude Console's **Connect workload** wizard, which configures Workload Identity Federation between Microsoft Entra ID and the Claude API. It chooses which Entra token version the federation issuer is registered for. Its default is v1, a setting meant for tenants whose existing app registrations emit v1.0 tokens. A workload whose Entra tokens are v2.0, such as an Azure Kubernetes Service pod requesting tokens from an audience registration configured for v2.0, needs the selector changed to **v2.0 (login.microsoftonline.com)**.